Students using a homework-feedback site get instant comments on short answers, and their longer essays are queued for bulk processing overnight. The developer wants one ready-made AWS permission set for both jobs, as small as possible.

On Claude Platform on AWS, that is the `AnthropicInferenceAccess` managed IAM policy, the narrowest managed policy sufficient to run inference (model calls). It covers synchronous and batch inference alike by granting:

- `CreateInference` and `CountTokens`
- `CreateBatchInference`, `CancelBatchInference` and `DeleteBatchInference`
- `CallWithBearerToken`, for API key authentication
- `Get*` and `List*`

The developer attaches it to the backend's role. Essay results come back through `GetBatchInference`, which `Get*` includes. Those same wildcards are broad, though: they let the role read every API resource except those under Safety Cases, in every workspace. A custom policy listing only the needed actions is the way to read less.